**Why stream events pause while a tool runs**

A loop reading events from a streaming Anthropic Python SDK tool runner may stall for the duration of a tool call. That wait is expected when tools execute during the reply: the runner handles a single call at a time, taking them in the sequence in which the model moved past each one, and stream reading is held up until the current call finishes. The setting that produces this behavior is `run_tools_eagerly=True`, passed to `client.beta.messages.tool_runner()` along with `stream=True`.